Everything saved without complaint when the developer of a board-game café's reservation bot registered an identity provider with Anthropic. At runtime, however, the bot's login to the Claude API was refused.

Both outcomes are possible because Workload Identity Federation (WIF) validates at two separate moments. WIF lets a workload trade a JWT from its identity provider for a short-lived Anthropic access token. The first moment is when you create or update an issuer (the registered identity provider) or a federation rule, where fields such as `name`, `issuer_url` and `workspace_id` are checked. The second is at exchange time, when `POST /v1/oauth/token` verifies the incoming JWT's size, algorithm, `kid`, required claims and lifetime.

A clean save only shows that the configuration passed. The developer should decode an actual token and compare it with the exchange-time constraints and the rule's `match` block.